**Agents on our self-hosted Claude Managed Agents box occasionally lose their integrations. Sometimes MCP tools are missing, and sometimes an OAuth-backed service stops working after a while. Where do I look?**

Those symptoms match two separate behaviors of a self-hosted server.

For missing MCP tools, look for a failed connection. Some failed MCP connections aren't retried, so the tools can stay absent, and you might need to start a new session to get them back.

For access that ends later, check OAuth token refresh. Refreshing requires that the host of the token endpoint is allowed on your server. If it isn't, the agent loses access when its current token expires. Allow the token endpoint's host so that refresh can work.